Several designers who build chat interfaces on the Model Context Protocol want to meet regularly and compare problems. None of them can promise a spec proposal or code, and they fear being told they are not a real group.

An MCP Interest Group fits them. SEP-1302 (created 2025-08-05, Final) weighed using one Working Group concept for everything and rejected it. Both the CWG and the Steering group had seen regular tension over the question "is XYZ really a working group? how will maintainership work?" The SEP therefore defined two kinds of group. Interest Groups were made explicitly discussion-oriented, with maintainer involvement optional, so conversation could proceed without the formal expectation of deliverables that a well-defined Working Group carries. The designers would ask for an Interest Group rather than a Working Group. SEP-1302 is preserved as accepted and does not reflect changes made after finalization.